Bookmarks for the Fable and Mythos documentation at versions 5 and 5.1 look alike, with the name placed right after the domain: https://www.anthropic.com/claude-fable-5-mythos-5-system-card and https://www.anthropic.com/claude-fable-5-1-mythos-5-1-system-card. These open the system cards for Claude Fable 5 and Mythos 5 and for Claude Fable 5.1 and Mythos 5.1. Version 5.2 breaks the pattern by adding `/document/` to the path. The address https://www.anthropic.com/document/claude-fable-5-2-mythos-5-2-system-card is the one for the Claude Fable 5.2 and Mythos 5.2 System Card.